**Q: I thought the Devin team stayed on Opus because Fable-class models cost too much. Isn't that still the case with Fable 5.1?**

Not according to its testimonial on Anthropic's Claude Platform page. The customer behind Devin said it was moving its Opus 5 traffic in Devin to Claude Fable 5.1 on launch day. In its testing, Fable 5.1 "matched or edged out Fable 5" at a lower cost per task. It also credited the new cache read pricing, the rate for reading prompt content stored through prompt caching, with making a Fable-class model "finally economical" for workloads it had kept on Opus, starting with code review. The Claude Platform page lists Fable 5.1 cache reads at $0.25 / MTok; cache read prices differ by model.